**Ultrareview on a repository's first commit**

On Claude Code v2.1.277 or later, ultrareview (the research preview cloud review, `/code-review ultra`) handles a first commit by reviewing all of its files, since no earlier commit exists for comparison. You must confirm this in the launch dialog, and the usual size limits apply (500 files and 8,000 lines by default, subject to change). The `claude ultrareview` subcommand and `claude -p` refuse a first commit and direct you to an interactive session. When untracked files are present, ultrareview refuses and tells you to `git add` those you want reviewed.